**Why the error count jumped after an update**

An on-call engineer named Priya was paged on a quiet morning. The alert that counts failed steps in her company's Claude Code monitoring had climbed right after developers updated, although nobody had reported trouble.

One change to check is in Claude Code 2.1.346, released December 11, 2026. It altered the OpenTelemetry spans that Claude Code sends, a span being the record of one step in a trace. From that version, failed turns have the status error. Any dashboard or alert that counts that status should be checked, because failed turns now fall into the count.

The release also added `error.type`, request settings and tool names to the spans. Priya can use `error.type` to see what kind of failure each span recorded, review her alert's threshold against the new counting, and look at request settings and tool names when she investigates a failed turn.